The Bajaj Finance connector for Claude, which links Claude to a Bajaj Finance account, identifies users by their registered mobile number. Its Claude marketplace listing describes this as a secure sign-in. After signing in, the user asks Claude questions about the account in everyday language. The listing gives two examples: "When is my next EMI due?" and "How much limit is left on my EMI Card?" In both, EMI means equated monthly instalment.